The `target` argument of `client.beta.organization.claude_tag.bundles.targets.create()` in the Python SDK says where a Claude Tag Bundle, a named set of access, is attached. The Bundle's ID comes first.

```python
client = anthropic.Anthropic()

target = client.beta.organization.claude_tag.bundles.targets.create(
    "capp_011CZkZjLP1cWxj5EtMmdgbq",
    target={
        "type": "slack_channel",
        "slack_channel_id": "slch_011CZkZmRt4vNq8sHbYw2KdX",
    },
)
```

For a workspace, send type `slack_workspace` with `slack_workspace_id`. Channel members can use a channel's Bundles through Claude, and a workspace attachment also reaches public channels, so attach sensitive Bundles only to private channels. The API is in beta, for Claude Enterprise organizations only.